Lena's target company reports in one currency, its market data arrives in another, and her draft shows revenue in billions beside EBITDA in millions. A reader comparing those lines would have to convert in their head. The fsi-strip-profile skill, from the investment-banking plugin in Anthropic's anthropics/financial-services repository, handles this in the research and planning step for a strip profile, which is a company profile for pitch books and client presentations. It calls the step normalization and sets two rules. All amounts are converted to one consistent currency. The scale is also kept consistent: either $mm (millions) or $bn (billions) throughout the profile, never mixed. Applied to Lena's draft, revenue and EBITDA would both appear in the same currency and both in $mm, or both in $bn.